**Direct-path credential check in `cma-dispatcher`**

The direct-path preflight of `cma-dispatcher`, the only holder of a CMA environment key, fails a SandboxTemplate in three credential cases. A container carries the environment key as an env of that name, a valueFrom, an envFrom, or a mounted Secret or ConfigMap. A container reads a `kubernetes.io/service-account-token` Secret by mount, envFrom or env valueFrom. A container other than `fetch` sets `CMA_DISPATCHER_URL`, `CMA_SA_TOKEN_FILE` or `CMA_CA_FILE`. A Secret or ConfigMap the check cannot read counts as carrying the key, and an unreadable Secret counts as a service-account-token Secret.